The Contact Center iOS preflight runbook in the partner-built Zoom plugin for Claude ends its fast decision tree with rejoin and resume failures. The entry reads "Rejoin/resume fails -> lifecycle callbacks or deep-link/scheme config mismatch." A developer seeing this symptom in a Zoom Contact Center integration is directed to lifecycle callbacks, which the runbook elsewhere says iOS integrations should forward, or to the deep-link/scheme configuration.